`session_thread_id` sets the target of a `user.interrupt` event in Claude Managed Agents (beta). With the field present, the event is aimed at the specific session thread that it names. Without it, every non-archived thread in the session is interrupted, the primary thread included. In Python, the event goes through `client.beta.sessions.events.send`:

```python
client.beta.sessions.events.send(
    session.id,
    events=[{"type": "user.interrupt", "session_thread_id": thread.id}],
)
```